Adaptive thinking runs on every Claude Opus 5.5 request and has no off switch. The Claude API returns a 400 error for this setting regardless of effort level:

```json
{"thinking": {"type": "disabled"}}
```

Effort, the token-spending level in `output_config.effort`, is therefore the primary control over how much Claude Opus 5.5 reasons and what a request costs. When it is `xhigh` or `max`, make `max_tokens` large, because that hard limit counts thinking plus response text.